**I've been poking around the Investment Banking plugin in anthropics/financial-services, and I assumed the `/cim` command file would spell out all the steps for writing the memorandum. Is that where the drafting instructions live?**

No, the command file is very short and points Claude to a skill for the work. Its central instruction to Claude is a single line:

```
Load the `cim-builder` skill and structure a CIM for the specified company.
```

So when you run `/cim`, Claude is told to do two things: load the skill named `cim-builder`, and then structure a Confidential Information Memorandum (CIM) for the company in question. The plugin's README lists `cim-builder` under its Deal Materials skills and describes it as "Draft Confidential Information Memorandums".